Asking your Anthropic account team becomes a required step ahead of real traffic in one bucket scenario. Picture a second Enterprise Frontier Safeguards (EFS, beta) workspace on Claude Models on Google Cloud (Anthropic managed), pointed at the organization's existing bucket while the first workspace keeps sending data there. Fresh objects may turn up after your test requests, yet they aren't evidence that the second workspace's bucket selection is in effect. The condition that triggers this step is a bucket already in use by another workspace.